**Q: My agent's shell commands touch `/tmp`, and I'd like them pointed at `/tmp/sandbox` once the user has approved. What does that look like in the Claude Agent SDK?**

Copy the `Bash` input in your permission callback, rewrite its `command` field, and return the copy in an allow result. Inside a Python `can_use_tool(tool_name, input_data, context)` callback:

```python
if tool_name == "Bash":
    sandboxed_input = {**input_data}
    sandboxed_input["command"] = input_data["command"].replace(
        "/tmp", "/tmp/sandbox"
    )
    return PermissionResultAllow(updated_input=sandboxed_input)
```

Inside a TypeScript `canUseTool: async (toolName, input)` callback:

```typescript
if (toolName === "Bash") {
  const sandboxedInput = {
    ...input,
    command: (input.command as string).replace(/\/tmp/g, "/tmp/sandbox")
  };
  return { behavior: "allow", updatedInput: sandboxedInput };
}
```

Put the user prompt ahead of this branch and deny if the user declines. For other tools, allow with the original input. The `Bash` tool then executes the rewritten command.